**Briefing: exact values and names in the beta Analytics API**

Code that parses data from the Claude API's beta organization Analytics API has to match strings exactly. This briefing collects several types whose values and field names are fixed.

**Service tiers.** `BetaAnalyticsServiceTier` has six values:

```
"batch"
"flex"
"flex_discount"
"priority"
"priority_on_demand"
"standard"
```

Flex and priority each appear in two values, while batch and standard appear once.

**Product surfaces.** `BetaAnalyticsProductFilter` names the publicly documented product surfaces and has 10 values. Three of them are `"chat"`, `"chat_cowork_unified"` and `"claude-tag"`. The last is written with a hyphen in this type and identifies Claude Tag, which is the Claude product in Slack.

**Projects in the new projects experience.** `BetaAnalyticsSessionProjectActivity` carries per-project activity data for a given day for these projects. Two small enumerations go with it:

```
BetaAnalyticsSessionProjectGroupBy = "rbac_group_id" or "user_id"
BetaAnalyticsSessionProjectStatus = "active" or "archived"
```

The first names a dimension for grouping project activity. The second gives the two possible statuses of such a project.

**Server tool use.** `BetaAnalyticsServerToolUse` is an object rather than a set of strings. Its field `web_search_requests` is a number that gives how many web search requests were made. An illustrative object for 12 requests looks like this:

```json
{ "web_search_requests": 12 }
```